Handling only `text_delta` and `input_json_delta` leaves a gap in a client that streams Claude Messages API responses containing thinking. Those two types cover text and tool input. The client should also know that a thinking block broken off by an interrupted stream is not recoverable from the part that arrived. To stream the thinking itself, the client needs two further delta types: `thinking_delta` and `signature_delta`.